`client.organization.plugins.versions.retrieve` is the Python SDK method for reading one plugin version from the Plugins API, which is limited to Claude Enterprise organizations. Its positional argument is the version ID or the string `"latest"`, and the plugin is given through the keyword `plugin_id`. The returned object has fields including `id` and `manifest_version`. The Enterprise Admin API key in use needs the `read:plugins` scope.

```python
import anthropic

client = anthropic.Anthropic()

version = client.organization.plugins.versions.retrieve(
    "latest",
    plugin_id="plugin_01Hq3vX8kZcN2mB7pR4tY9wL",
)

print(f"id: {version.id}")
print(f"manifest_version: {version.manifest_version}")
```